A solo developer runs a houseplant-care chatbot. Some users chat for months in one conversation, and she has no interest in tracking history size or rewriting message lists herself. Her code appends each response and sends the next question, and she wants to keep it that way.

Compaction at a token threshold, a beta feature of the Claude API with its own beta header, preserves that pattern. She adds one parameter to her ordinary requests and sets a trigger. When input tokens reach the trigger, the API decides to compact: Claude writes a summary of the older turns, carried in a compaction block.

Afterward she appends the response as usual. The API drops what came before the compaction block, so her code performs no swap. The alternative kind, compaction on demand, would have her choose the moment and write a loop that requests the summary and swaps it in.